**Q: What does `"thinking.type.enabled" is not supported for this model` mean? I thought Claude Sonnet 5.6 was a thinking model.**

It is, but it accepts only adaptive thinking, in which the model determines when and how much to think. The full 400 error reads:

```text
"thinking.type.enabled" is not supported for this model. Use "thinking.type.adaptive" and "output_config.effort" to control thinking behavior.
```

It means your Messages API request carried a thinking budget, `thinking: {"type": "enabled", "budget_tokens": N}`, the form used on models such as Claude Sonnet 4.6. Remove the budget, send `thinking: {"type": "adaptive"}`, and set an effort level such as `output_config: {"effort": "medium"}`. If you still want thinking text in responses, also set the thinking `display` to `"summarized"`, because Claude Sonnet 5.6 returns no thinking text by default.